**Filtered blocks still have the wide type in TypeScript**

*After `response.content.filter(...)` the compiler won't treat my browser calls as tool use blocks. Fix? And what are the array types, here and in Python?*

Give the filter callback a type guard. This is how Anthropic's manual loop for the beta browser toolset narrows the calls and types its arrays, with `browser` as the driver:

```typescript
const messages: Anthropic.Beta.BetaMessageParam[] = [
  { role: "user", content: "Open example.com" }
];
const calls = response.content.filter(
  (block): block is Anthropic.Beta.BetaToolUseBlock =>
    block.type === "tool_use" && block.toolset_name === browser.toolsetName
);
const results: Anthropic.Beta.BetaToolResultBlockParam[] = [];
```

The Python SDK has matching names in `anthropic.types.beta`. Import them with `from anthropic.types.beta import BetaMessageParam, BetaToolResultBlockParam`, then annotate the history as `list[BetaMessageParam]` and the turn's results as `list[BetaToolResultBlockParam]`.